**Salesforce sandbox setup for Claude Desktop**

A Salesforce sandbox org connects to Claude Desktop with three differences from the standard setup. The org preparation, which covers registering the agent, copying the Consumer Key and activating the Salesforce MCP server, is done in the sandbox. The authorization server is the sandbox's login URL, for example `["https://test.salesforce.com"]`. The MCP server entry's URL changes to:

```
https://api.salesforce.com/platform/mcp/v1/sandbox/platform/headless
```